**Our sales managers keep asking me for numbers. My understanding is that Snowflake has a Claude tool where they could just type the question in ordinary English. Have I got that right?**

Yes. The tool is Snowflake CoWork, a natural language analytics product powered by Claude. Users ask business questions in plain English, and CoWork answers them from the organization's governed data. Snowflake's Claude Marketplace listing says those answers are accurate and explains the basis for them: "Every response is grounded in Snowflake's semantic layer." That grounding is the listing's own claim about how CoWork works. CoWork sits alongside two other Claude-powered Snowflake products, the coding assistant Snowflake CoCo and Cortex Agents, and the listing says everything runs in Snowflake.